On Monday, a school district's administrator added a partner organization to the list of accounts permitted in Claude Desktop. By Wednesday, most teachers could switch to it, but a laptop that had sat in a cabinet all week still refused. He suspected that the save had failed.

The save was fine. Changes made in the Enterprise Admin Console to the **Block other accounts after a member signs in** switch or to the **Allowed organizations** list don't reach all devices at the same moment. A device gets the change when a user next uses Claude Desktop on it while signed in to the district's organization. Two conditions must both hold: someone uses the app on that device, and the account is signed in to the organization that made the change. The laptop updates once a teacher opens Claude Desktop on it signed in to the district's organization.